# Design note: an activity feed for multi-agent work in Claude Code

**Goal.** Show a team what Claude Code's subagents, tasks and teammates are doing, using hooks.

**Events to subscribe to.** `SubagentStart` reports that a subagent was spawned, and `SubagentStop` that it finished. `TaskCreated` fires while a task is being created via `TaskCreate`, and `TaskCompleted` while one is being marked as completed. `TeammateIdle` fires when an agent team teammate is about to go idle. `Notification` fires when Claude Code sends a notification. `MessageDisplay`, which fires while assistant message text is displayed, is left out because the feed does not show message text.

**Hook type.** We chose `"type": "http"`, which POSTs event data to a URL. A `"command"` hook, the most common type, would run a shell command, and `"mcp_tool"` would call a tool on a configured MCP server. The feed needs no judgment, so `"prompt"` (single-turn LLM evaluation) and `"agent"` (multi-turn verification with tool access, experimental and subject to change) do not fit.

**Worktree events are excluded.** `WorktreeCreate` fires when a worktree is being created via `--worktree`, `isolation: "worktree"`, or for a background session, and it replaces the default git behavior, so it is not a passive observer. `WorktreeRemove` fires when a worktree created by such a hook is being removed.

**Known limit.** Matching hooks run in parallel, and a `deny` from one does not suppress another's side effects. A `PreToolUse` logger on `Bash` still records `rm -rf /tmp/build` when a guardrail hook blocks it, so such entries mean attempts.